**My plan for catching a rogue CA on our MCP tunnel is an inbox rule that flags security mail from Anthropic. Good enough?**

That rule would never fire for this event. Anthropic sends no email when the certificate authority (CA) certificates on a Claude Enterprise MCP tunnel change, so spotting a CA that you didn't add is your organization's job.

It matters because Anthropic verifies your proxy's server certificate against the tunnel's CAs. An attacker who holds both a connect token and a setup token can add their own CA, run a proxy that Anthropic trusts, and read your requests. Look for added CAs on the tunnel's page in **Organization settings > Tunnels**, or in the Compliance API if it's turned on.